A seven-day lifetime for a Claude Files API upload is written as 604,800, because the Anthropic C# SDK (12.41.0 or later, no beta header) expresses expiry in whole seconds measured from the moment of upload. That figure fits inside the allowed span, which starts at 3,600 seconds (1 hour) and ends at 7,776,000 seconds (90 days). The choice is made once, since no later change is possible, and it does not guarantee deletion. The property of `FileUploadParams` that holds it is `ExpiresInSeconds`.

```csharp
ExpiresInSeconds = 604800, // 7 days
```